A Compliance API export of Claude in Chrome conversations, available to Claude Enterprise organizations, should run on a regular schedule. Retention is one reason: it can remove conversations from the API before they have been exported. User deletion is the other: once a user deletes a remote session or a chat, the API stops returning its message content.